Skill 8 (Integration and Synthesis) of the Bio-Research plugin's scientific-problem-selection skill sets a standard for a research project's problem statement. The statement should be clear. It should be general enough to be interesting and to connect to a broad principle, and at the same time specific enough to be distinctive and tractable. The problem statement is one of the elements of the story that the skill asks a project to tell.